An amateur-astronomy observation log lets stargazers enter with their Claude accounts. To confirm that someone's access still stands, the developer's stopgap forces everybody through the login again every so often, and users find it tiresome.

Signing in with Claude, a Beta Service on Claude Platform, has a better fit. A sign-in gives the app a signed ID token with the details that the user approved. An app that wants new ID tokens later asks for offline access. Checking that the user's access hasn't ended is one use for those later tokens, and it is the check that the stopgap was imitating.

A sign-in with offline access also makes a sign-in connection, which either the developer or the stargazer can end.